After an administrator blocks local sessions in Claude Desktop (v1.37937.0 or later), users can go on running the Claude Code CLI on their machines, using Cowork sessions and Cowork scheduled tasks, and starting cloud sessions. Switching off cloud sessions takes a separate control, the **Cloud sessions** setting found under Admin console controls. None of these uses is governed by the managed settings key that blocks local sessions, meaning the Desktop sessions that run Claude Code on the user's own computer. That key is `disableDesktopLocalSessions`.